Noor, who maintains an open-source charting library, got a summary saying automated review caught most of her old bugs. The total doesn't tell her which one slipped by, and she also wants to look back at last week's run, whose terminal window is long closed.

Each score from Claude Code's `/eval-builder` combines results from many pull requests. For the detail, she asks Claude:

```text
Which bugs did /code-review miss, and why?
```

Last week's run is still available. Results are saved next to the test set, the list of past pull requests kept in `.claude/code-review/eval/`, so Noor can ask about earlier runs as well. The answers show her what a new `REVIEW.md` rule should address.

`/eval-builder` is in public beta and needs Claude Code v2.1.346 or later and a Claude subscription, not an API key.